**Project skills in Claude Code and Claude Tag channels**

Project skills are Claude Code skills shared by committing the `.claude/skills/` directory to version control. Each skill is a folder with a `SKILL.md` file of instructions, for example `.claude/skills/deploy/SKILL.md`. Their reach extends beyond Claude Code sessions: project skills committed to a repository also load when that repository is used in a Claude Tag channel.